**Why is `dontAsk` missing from my mode selector in Claude Desktop?**

The Code tab's mode selector lists the `dontAsk` permission mode for a new local, SSH, or WSL session once the `permissions.defaultMode` key is set to `dontAsk` in one of three places:

- server-managed settings
- your computer's managed settings
- `~/.claude/settings.json`, which works for a local session

Windows users should keep WSL sessions on before adding a managed settings file.

Version matters too. A WSL session needs Claude Desktop v18.57950.0 or later for `dontAsk`, and using it with a third-party provider, such as Amazon Bedrock or Microsoft Foundry, needs v5.11492.0 or later. After setting the key, look for the option in a new session.